An engineer building his own multi-system assistant studies how a published plugin gathers data from many places without waiting on each in turn. The `/pre-meeting` skill in Anthropic's Claude for Financial Advisors plugin sends one `claude-for-financial-advisors:source-extract` subagent per data source through the Agent tool:

```
Agent(claude-for-financial-advisors:source-extract)
```

All of these calls go in a single message so that they run concurrently. Each runs in the foreground, with `run_in_background: false`, so every result comes back as its call's result within the same turn. The pattern holds even when only one or two systems are connected; each source still gets its dispatched read. The exception is a source whose systems overlap, such as two CRMs. That read waits until the advisor names which system is the book of record.